Response-reading code that acts on content straight away needs a gate in front of it for Claude Opus 5.6. After an upgrade to the newest SDK version, the code inspects the stop reason before anything else. Tool calls run on `tool_use` alone, and JSON output counts on `end_turn` alone. This applies to structured outputs and strict tool use migrated from Claude Sonnet 5.5 or 5, or from Claude Opus 5.5, 5, 4.8, 4.7, 4.6, 4.5 or 4.1. None of those models returns the schema mismatch stop reason, `schema_enforcement_failed`, which Amazon Bedrock replaces with an error.